A hobbyist maintains an open-source research agent for amateur historians. After finding scores on the DeepResearch Bench II leaderboard, she drafts a README table that ranks those entries beside the Claude results Anthropic published for Claude Platform, such as 59.6% for Claude Opus 5.5 at `medium` effort on 44 tasks.

That table would mix unlike numbers: Anthropic's scores are not comparable with the benchmark's leaderboard. In its November 3, 2026, measurement, Claude Opus 4.6 acted as the judge, the model that checks each report against the benchmark's rubrics. It followed the benchmark's rubric protocol, but the original benchmark uses a different judge, and an Anthropic judge may favor the house style.

She should give Anthropic's figures their own table, label Claude Opus 4.6 as the judge, and use them only to compare the Claude models and effort levels measured there.